**Do Google service accounts in the same project share the first digits of their `sub` value? I'm hoping to spot ours that way when setting up Workload Identity Federation for the Claude API.**

Don't count on it. Workload Identity Federation (WIF) lets a Google Cloud workload exchange a Google-signed identity token for a short-lived Claude API access token. In that identity token, `sub` holds the Google service account's numeric unique ID. The number is opaque and has no stable prefix, so its leading digits can't be used to recognize a project or a group of accounts. Treat the whole value as a single identifier and look it up for each account:

```bash
gcloud iam service-accounts describe inference-worker@my-project.iam.gserviceaccount.com --format='value(uniqueId)'
```

The readable service account address travels separately, in the `email` claim.